`session_creation_rejected_error` does not pause a Claude Managed Agents (beta) scheduled deployment in two situations. The first involves async tools: the deployment enables them, but a run's session can't use them, so that run fails. If runs keep failing this way, update the deployment to turn async tools off by setting `async_tools` to `{"type": "disabled"}`. The second situation is a retired model on Claude Platform on AWS, where the deployment stays active and each scheduled trigger records this error until the agent is updated and the deployment is moved to the agent's latest version.